**Next Token Prediction: autocomplete rather than search**

Next Token Prediction, the word-by-word writing of answers based on what tends to follow what, makes generative AI closer to a vastly sophisticated autocomplete than to a search engine. Claude Academy's AI Capabilities and Limitations course traces two results to this single property. One is fluency, the smooth and confident text that models produce. The other is hallucination, where the model fabricates content.